Hold off on revoking the new certificate authority (CA) if you're returning a Helm-installed Claude Enterprise MCP tunnel to the CA you supplied earlier. The `openssl verify` check against the old `ca.crt` and the restart come first. The old CA stays unrevoked throughout, and it qualifies only if it's active and over 90 days from expiry. Afterward, the unused certificate is revoked and the new Secret deleted. The return begins by rerunning setup with the old Secret's name in `certificates.caSecret`.